**20 by default, 1 to 1000 allowed**

A call to the Claude API's List Spend Limit Increase Requests endpoint that says nothing about size uses a default of 20. A caller who wants a different size can choose any number from a minimum of 1 up to a maximum of 1000. On this beta organization endpoint, `GET /v1/organizations/spend_limit_increase_requests`, the number goes in the optional query parameter called `limit`.